Last time Farid asked for help extending a forecast, he ended up retyping numbers into his spreadsheet, and the cells went stale as soon as an input changed. As head of finance at a construction supplier, he needs new quarters that still calculate.

Where he keeps his files decides this. If the driver model (the forecast model built on business drivers) and the prior memo sit in Claude's working folder, Claude writes the new forecast periods and the scenario tabs back as working formulas, next to the original. The working folder is one folder on his machine that he has given Claude access to in the Claude desktop app. A connected spreadsheet works as well. Farid moves the model and last quarter's memo into the folder, grants access, and then asks Claude to extend the model and run the scenarios.